# Test plan: key permissions for a marketplace onboarding tool

The tool under test uses the Plugins API in a Claude Enterprise organization. It validates a Git marketplace before someone connects it in claude.ai, sets the marketplace's default installation setting, and reads the marketplace back.

| Step | Endpoint |
| --- | --- |
| Validate | `POST /v1/organizations/plugin_marketplaces/validate_repository` |
| Set default | `POST /v1/organizations/plugin_marketplaces/{marketplace_id}` |
| Read back | `GET /v1/organizations/plugin_marketplaces/{marketplace_id}` |

**Test 1: `read:plugins` only.** Validation is allowed even though it is a `POST`. Reading back is allowed. Setting the default is not.

**Test 2: `write:plugins` only.** Validation and setting the default are both allowed. Reading back is not, as this scope grants no reads. The same scope is what the tool would need to create plugins or versions, change a served version, delete a plugin, or set and remove installation settings.

**Test 3: both scopes on one key.** All three steps are allowed, so this is the production configuration.

**Test 4: `read:org_audit` only.** Reading back is allowed. Validation and every write are outside the scope.

**Test 5: Compliance Access Key with `read:compliance_org_data` only, Compliance API on.** The expected result matches Test 4. This scope covers organization metadata (names, types, roles, groups) and effective settings, and it lets the key read through the Plugins API with no second key.

**Test 6: the same key, Compliance API off.** The `GET` returns `400`. It would not if the key also held `read:plugins` or `read:org_audit`. A key with no organization of its own returns `404` in this state.